After lowering a setting to speed up his puzzle site, Kenji finds the "how Claude reasoned" panel blank on some answers, and his code crashes when it assumes the first content block holds reasoning.

Nothing is broken. He uses adaptive thinking on Claude Sonnet 5.5 through the Claude API, where the model chooses how much to reason, and he reduced the effort level in `output_config`. At lower effort, Claude Sonnet 5.5 may decide a problem needs no thinking, and the response then has no `thinking` block. In the Claude Cookbook's five-talk scheduling puzzle, `"low"` and `"medium"` each returned 0 characters of thinking summary, `"high"` returned 423 and `"xhigh"` returned 813. His Python SDK code should filter by block type:

```python
import anthropic

client = anthropic.Anthropic()
response = client.messages.create(
    model="claude-sonnet-5-5",
    max_tokens=16000,
    thinking={"type": "adaptive", "display": "summarized"},
    output_config={"effort": "low"},
    messages=[{"role": "user", "content": "Solve this puzzle: ..."}],
)
summary = "".join(b.thinking for b in response.content if b.type == "thinking")
```

An empty `summary` means the panel can be hidden.